**`settingSources` and skill discovery in the Claude Agent SDK**

`settingSources` (TypeScript) or `setting_sources` (Python) controls which filesystem setting sources the Claude Agent SDK loads, and skills are discovered through two of them: `user` and `project`. Setting the option explicitly without those sources loads no skills, even when `skills` is `"all"`. Including both loads them.

```python
# Skills not loaded
options = ClaudeAgentOptions(setting_sources=[], skills="all")

# Skills loaded
options = ClaudeAgentOptions(
    setting_sources=["user", "project"],
    skills="all",
)
```

With default `query()` options, the SDK loads the user and project sources.